A real estate agent is about to spend three hours at showings with her phone silenced. She wants her inbox cleared, a listing brief written, and an agreement signed, yet she fears that either everything will stall or something will go out unchecked. Claude Duet, a research preview on Pro, Max, and Ultra plans, is designed around this case. Before it sends a message, makes a payment, signs a document, or deletes anything, it is designed to show what it's about to do and wait for her approval.

Her absence doesn't freeze the job. When she can't approve right away, Claude Duet finishes the rest of the task and brings the approval back to her later. Since it can make mistakes, she should read each request before confirming.